# Worked example: a split-pane teammate with no task tools in Claude Code

A developer runs Claude Code in a local terminal on a model later than Opus 4.7, Sonnet 4.6 and Haiku 4.5. There the task-tracking tools (`TaskCreate`, `TaskGet`, `TaskUpdate`, `TaskList`) stay off until you opt in. She uses an agent team whose split-pane teammates, each a separate Claude Code process, run that same model.

**First attempt**

```bash
claude --allowedTools TaskCreate
```

Naming one tool in `--allowedTools` opts her session in. Subagents, which have the tools only when the session does, now have them, and an in-process teammate would too. The split-pane teammate doesn't inherit `--allowedTools`. With no `--tools` list or deny rule and `CLAUDE_CODE_ENABLE_TODO_TOOLS` unset for it, the teammate falls back to its model's default and has none.

**Second attempt**

She exports `CLAUDE_CODE_ENABLE_TODO_TOOLS=1` in her shell before starting. The session opts in again, yet the teammate is unchanged, since Claude Code doesn't hand an exported copy of this variable to it.

**What works**

```bash
claude --settings '{"env":{"CLAUDE_CODE_ENABLE_TODO_TOOLS":"1"}}'
```

Passed this way at startup, the variable is set for the teammate too.

**The alternative**

A split-pane teammate does inherit `--tools`, so naming the task-tracking tools there gives it those tools whatever its model. That flag restricts built-in tools to the ones it names, so she would list the other built-in tools she uses as well. If she forgot `TaskUpdate`, the teammate would lack it. Deny rules are also inherited: one that names a task-tracking tool removes that tool from the teammate.